**Q: I'm new to connectors. How many tools come with the Coinbase one for Claude, and are there any that aren't about orders, portfolios or products?**

A: The Coinbase connector, which lets you view your Coinbase account in Claude, lists 14 tools. Eleven have names that begin with `coinbase_orders_`, `coinbase_portfolios_` or `coinbase_products_`. The other three are `coinbase_balance`, `coinbase_fees` and `coinbase_agent_controls_get`.

The first two match things that the connector's Claude marketplace listing says you can check, namely balances and fees. The listing names `coinbase_agent_controls_get` among the tools without describing it further. The connector as a whole has read-only access, so trades are previewed or placed in the Coinbase app.